**Q: A coworker uses the `ant` CLI with Amazon Bedrock, so I figured it would handle signing for `bedrock-mantle` too. Will it?**

It won't. The `ant` CLI has no request signing for `bedrock-mantle`, the Amazon Bedrock endpoint that serves Claude through the Messages API at `/anthropic/v1/messages`. The CLI can call Bedrock's other endpoint, `bedrock-runtime`, where the `InvokeModel` and `Converse` APIs live, and that may be what your coworker is doing.

To reach `bedrock-mantle`, pick one of two tools. With cURL, sign using `--aws-sigv4 "aws:amz:us-east-1:bedrock-mantle"` (shown for `us-east-1`) and your AWS credentials. With the SDK, use its Bedrock client, such as `AnthropicBedrockMantle` in Python or TypeScript.